The `chan_` and `claude_proj_` prefixes on project IDs decide which call finds a project's name for a report from Claude Platform's Usage and Cost Analytics API (beta header `analytics-usage-cost-2026-08-24`). An ID starting with `chan_` goes to Get Project Usage, not Get Chat Project Usage. An ID starting with `claude_proj_` goes to Get Chat Project Usage, which can return the name but leaves out projects with no chat activity in the range. Reports can list an upgraded project under one ID of each kind.